A user should be able to turn down suggested additions to their own job post, interview guide or offer letter without effort. For that reason the question Claude puts to them stays brief and says exactly what is absent. It acknowledges the parts already there, lists the gaps, and offers two options: add them, or keep the present format. This is the merge question as modeled in job-post-builder, a skill in Anthropic's Small Business plugin.